**Creating a target on a Claude Tag bundle**

*First time using the Claude Tag calls here. I have a bundle's ID and need to put a new target on that bundle. What does that look like with Anthropic's TypeScript SDK?*

You want the `create` method of the beta namespace `client.beta.organization.claudeTag.bundles.targets`. Give it the bundle's ID, followed by a params object. In this code, `client` is your SDK client, `bundleID` is the ID you have, and `params` holds the request parameters:

```ts
const target = await client.beta.organization.claudeTag.bundles.targets.create(
  bundleID,
  { ...params },
);
```

That call becomes POST /v1/organizations/claude_tag/bundles/{bundle_id}/targets, and the result is a `BetaClaudeTagBundleTarget`. The targets namespace has no `update` method; its other methods are `retrieve`, `list` and `delete`.